The `order_by` and `order` arguments decide the sequence in which the Admin API lists Claude Academy enrollments, members' records in Anthropic's courses. In the Python SDK, ascending order on `updated_at` starts with the enrollment that changed longest ago:

```python
enrollments = client.organization.academy.enrollments.list(
    order_by="updated_at", order="asc", limit=1000
)
```

The last enrollment read then marks where the next run can begin, so it fetches only what changed. The endpoint is limited to Claude Enterprise organizations that don't have HIPAA readiness enabled.